**Seeing an MCP App's UI, messages and logs while testing**

A developer who has built a Model Context Protocol tool with a user interface (an MCP App) needs to watch it render and see what it sends. The `ui/message` submissions that the view makes and the `notifications/message` logs that it emits can be read in panels directly under the rendered UI, which is isolated in a sandboxed iframe on its own port while the `ui/*` bridge is exercised. All of this is in the MCP Inspector web client, on the tab named Apps, which is shown only for servers that expose MCP App tools.